**Runbook: changing vault contents for agents that run in `limited` cloud sandboxes**

*Product:* Claude Managed Agents (beta, header `managed-agents-2026-04-01`). A vault holds vault credentials, of types such as `mcp_oauth`, `static_bearer` and `environment_variable`.

**Step 1. Pick the place to run.** Work from your own machine, CI or servers. Vault writes sent from a `limited` sandbox are rejected with 403 or are scheduled to be.

**Step 2. Check the change against the schedule**, in case old sandbox code still makes it.

| Change sent from the sandbox | Session's organization's key | Another organization's key |
| --- | --- | --- |
| Create or update `mcp_oauth` with a `refresh` block | 403 already | 403 already |
| Create `mcp_oauth` or `static_bearer`, or update its `auth`, without `refresh` | 403 from a later date | 403 in stages from December 14, 2026 |
| Create `environment_variable` or update its `auth` | 403 from a later date | 403 in stages from December 14, 2026 |
| Create or update a vault, or edit only a credential's `display_name` or `metadata` | 403 from a later date | 403 in stages from December 14, 2026 |

C# and Go spell these fields `Refresh`, `Auth`, `DisplayName` and `Metadata`. Java and PHP use `displayName`.

**Step 3. Keep both halves of a replacement outside the sandbox.** Archiving or deleting cannot be taken back: the credential can't be used again, and when the target is a vault, neither can any credential inside it. With the session's organization's key the sandbox errors do not block that removal, yet creating the replacement from the sandbox can fail with any key, which leaves nothing usable. Send the removal and the creation from the location chosen in step 1.